Priya handles vendor onboarding at a logistics company whose engineers build on the Anthropic API. Filling in the vendor record, she reaches a field asking which companies run the infrastructure that handles the company's requests. She had assumed the answer was a single hosting company and was about to type in a guess.

A single name would be wrong. For its commercial products, such as Claude Enterprise and the Anthropic API, Anthropic uses multiple cloud service providers to process customer data. Anthropic documents these providers in its Subprocessor list, so Priya should take the names for her record from that list. If she also wants to hear about where Anthropic or those Subprocessors operate without checking back by hand, she can subscribe to Anthropic's Trust Center News Feed, which sends proactive updates.